The Zoom plugin's Video SDK Linux note on cloud recording, `cloud-recording.md`, has a stated use. It applies when someone asks for "recording" but the real requirement is media output or export behavior in a Zoom Video SDK session. Its instruction is to clarify with customers how Meeting cloud recordings differ from Video SDK sessions: the former are managed via Meeting product settings and REST APIs, while the latter have a different lifecycle. The Zoom plugin is a Claude plugin in Anthropic's knowledge-work-plugins repository.